When Anthropic has verified a developer's identity, that developer's plugin can carry the Verified developer tier in the Claude marketplace. One plugin with that tier is filed under Marketing, APIs and Finances and serves people running Meta (Facebook and Instagram) and TikTok advertising from Claude. That plugin is Adspirer Social Ads, made by Adspirer.